**The Faraday connector isn't create-only, right? I think Claude can also archive or delete things there.**

Right. Besides its many `create_*` tools, the Faraday connector for Claude lists two archive tools, `archive_resource` and `archive_use_case`, and three delete tools, `delete_resource`, `delete_upload` and `delete_webhook_endpoint`. The list also includes `force_update_resource` and `get_account`. Keep in mind that the `delete_*` tools are write tools, so they change the Faraday account you are signed in to. By contrast, `get_account` matches the `get_*` pattern of the read tools, which return configuration and statistics.